To offer models in Claude Code's `/model` picker, an Anthropic Messages format gateway lists each one with an identifier and, if it likes, a friendly name and a short summary. An identifier alone is enough, as the `claude-opus-4-8` entry shows:

```json
{"data": [{"id": "claude-sonnet-4-6", "display_name": "Claude Sonnet 4.6", "description": "Default model for everyday coding tasks"}, {"id": "claude-opus-4-8"}]}
```

Those three values are the fields `id`, `display_name` and `description`, the latter two optional. They sit in entries of the `data` array that the gateway returns from `/v1/models` for model discovery.